January 2026 is the month to remember when judging how current the knowledge of Claude Opus 4.8 is. Up to that point the model's knowledge is at its most extensive and dependable, which is what the term reliable knowledge cutoff means. The same month is given as the training data cutoff for Claude Opus 4.8, a model released on May 28, 2026.